**First tokens and later tokens come from one URL**

An app in the Claude Platform OAuth beta gets tokens at two moments. Right after approval, it trades the callback's `code`, along with its PKCE `code_verifier` and the original `redirect_uri`, under `grant_type=authorization_code`. Later, it renews with a refresh token, as below. Each request also authenticates the client in its body.

```json
{
  "grant_type": "refresh_token",
  "refresh_token": "<current refresh token>",
  "client_id": "<client ID>",
  "client_assertion_type": "urn:ietf:params:oauth:client-assertion-type:jwt-bearer",
  "client_assertion": "<JWT from the identity provider>"
}
```

Both go as `POST` requests to the token endpoint, `https://auth.claude.com/v1/oauth/token`.